A unit-economics report for a translation-agency assistant shows two different token totals for the same aborted memory rebuild, read a few seconds apart. Both readings are genuine. The rebuild is a dream, a research-preview Claude Managed Agents job that consolidates a memory store. Canceling changes its status immediately, but in-flight work still winds down, so the `usage` fields might keep changing for a few seconds. The final count comes from polling until `usage` settles. In Python:

```python
import time

client.beta.dreams.cancel(dream.id)

previous = None
while True:
    dream = client.beta.dreams.retrieve(dream.id)
    current = (dream.usage.input_tokens, dream.usage.output_tokens)
    if current == previous:
        break
    previous = current
    time.sleep(10)
```

The loop ends when two consecutive readings match. Dreams are billed at standard API token rates for the selected model, and `usage` reports the totals.